**`workflow_run.created` and `workflow_run.status_ended` as bookends**

`workflow_run.created` opens a workflow run and `workflow_run.status_ended` closes it. Both are events of Claude Managed Agents (beta), where a workflow run is one execution of a program that an agent writes to run many agents. The first event is sent when the agent starts the run. The second comes after every other `workflow_run.*` event of that run. Between the two, the run is called open, and that holds in the idle (paused) state exactly as it does in the running state.